**We're on Claude's Team plan. Who can switch on the combined chat and Cowork thing so that MCP Apps show up on the Artifacts page?**

An Owner or Primary Owner. On Team and Enterprise plans, those roles control the unified Claude experience, which merges chat and Cowork, through the **Chat and Cowork unified** setting. It's in **Organization settings > Capabilities** at claude.ai/admin-settings/capabilities.

MCP App entry points, which let people open an app from the **Artifacts** page without asking Claude for it, require that experience. The setting satisfies only one condition, though. The organization also needs access to entry points and must not have set the tool or connector to **Blocked**, and each user must have connected the connector.